Every night, a script at an engineering firm re-applies the rules on which connectors staff may not ask for in claude.ai. Hamid notices that the timestamps never change after these runs, yet one jumped forward last week when nobody touched the script. Both observations match how `created_at` works on a Connector Request Block, the object that bars requests for one directory connector. The field is an RFC 3339 datetime string recording when the block was last set. Setting a block through the API when one is already present leaves it unchanged. An owner who declines the connector with a block again in claude.ai moves it. Hamid reads the field from `GET /v1/organizations/connector_request_blocks` with `anthropic-beta: ce-connectors-2026-09-16`, part of the beta Connectors API for Claude Enterprise organizations.